`ALLOWED_ORIGINS` is a server environment variable in the CopilotKit finance assistant quickstart of anthropics/claude-quickstarts. It takes comma-separated CORS origins and allows all origins by default. Setting it is one of three precautions the README advises before sharing a deployment, the others being to keep the URL private or to put auth in front. The warning exists because the deployed runtime has no auth and spends the owner's API credits on every message.